**What a discounted cash flow valuation is checked for**

Diluted shares rather than basic shares, a correct bridge from enterprise value to equity value, unlevered free cash flow properly derived from EBIT, a terminal value below 70% of total enterprise value, and a WACC (weighted average cost of capital) whose components are documented: a discounted cash flow valuation is expected to meet these conditions before it counts as sound. They appear on the "DCF Quality Checks" list for Task 3 (Valuation Analysis) of initiating-coverage, a skill in the equity-research plugin of the anthropics/financial-services GitHub repository.